A developer of a sports-recap writer for local newspapers searches her back-end config for the setting that gives the product permission to charge Claude usage to each paper. She finds none and assumes she has to request it somewhere.

The permission is a scope on the OAuth app, the product's registration with Anthropic. For Linked billing (beta, Claude API), where customers pay through their own Claude organization, the scope is:

```
billing:attribution
```

It is what lets the app bill its customers. The app receives it during creation in the Claude Console. After clicking **Create** on the OAuth apps page and entering a name and redirect URI, she looks under **What the app can do** and makes sure that **Bill and link to organizations** is selected. That selection gives the app the scope. She needs the Admin role in her Claude organization to do this.